Noor maintains a provisioning service at an engineering consultancy. Some of its requests to the Claude platform are rejected for breaking a rule that her organization has set, and she wants her logs to show which part of the request caused the rejection.

The Claude platform Workspaces API describes such a failure with a `WorkspacePolicyViolationErrorDetails` object. Its error code is `workspace_policy_violation`, returned with HTTP 400 when a request breaks the organization's Workspace Policy. Its `field` member, of type `WorkspacePolicyField`, names the request field that the broken rule applies to:

```json
{
  "error_code": "workspace_policy_violation",
  "field": "external_key_id"
}
```

The documented value of `WorkspacePolicyField` is `"external_key_id"`, but other values may be returned. Noor's parser should therefore log whatever string arrives in `field` and should not fail on an unfamiliar one.